Placing a Claude call inside your own OpenTelemetry span is only part of making the Anthropic TypeScript SDK's span a child of it. The setup also registers a context manager, the component that makes this nesting possible. The one to register is `AsyncLocalStorageContextManager` from the `@opentelemetry/context-async-hooks` package, and `context.setGlobalContextManager(...)` installs it alongside the tracer provider.

```typescript
import { context, trace } from "@opentelemetry/api";
import { AsyncLocalStorageContextManager } from "@opentelemetry/context-async-hooks";

trace.setGlobalTracerProvider(provider); // provider: your TracerProvider
const contextManager = new AsyncLocalStorageContextManager();
context.setGlobalContextManager(contextManager);
```